`ProcessEnvironmentWork` is the AWS IAM action (prefix `aws-external-anthropic`) on Claude Platform on AWS that authorizes a self-hosted sandbox worker to handle environment work items. With it, the worker can poll for items, acknowledge them, heartbeat, stop them, and post results on them. Its routes are:

```text
GET  /v1/environments/{id}/work/poll
POST /v1/environments/{id}/work/{work_id}
POST /v1/environments/{id}/work/{work_id}/ack
POST /v1/environments/{id}/work/{work_id}/heartbeat
POST /v1/environments/{id}/work/{work_id}/stop
```